**`marketplace_updated` and the request behind it**

`marketplace_updated` is recorded once when `POST /v1/organizations/plugin_marketplaces/{marketplace_id}` in the Claude Enterprise Plugins API changes a marketplace's default installation setting. One event covers the change however many plugins inherit the default: no per-plugin events accompany it, and no plugin's `updated_at` moves. The request works on organization-owned marketplaces, both `manual` ones and synchronized ones, and responds with the marketplace object. Aimed at a member's personal marketplace, it returns `403`.